Claude Projects, the knowledge hubs in the Claude apps, are best for three things: long-term context, reference materials and team collaboration. Files uploaded to a project, such as specs, meeting notes or research documents, are drawn on by Claude in every conversation within that project. Those strengths set projects apart from Claude Skills, which encode how a task should be executed instead of holding the information that Claude consults while working.